**Code review: an MCP server's reply to a `toolUse` sampling result**

*Context: an existing Model Context Protocol (MCP) server that uses Sampling with tools. Sampling lets a server request an LLM completion through the client. It is deprecated as of protocol version `2026-07-28`, and existing implementations SHOULD migrate to direct LLM provider APIs.*

The model stopped with `stopReason: "toolUse"` after producing two `tool_use` blocks, with the ids `call_abc123` and `call_def456`. The server built this follow-up message:

```json
{
  "role": "user",
  "content": [
    {
      "type": "tool_result",
      "toolUseId": "call_abc123",
      "content": [{ "type": "text", "text": "Weather in Paris: 18°C, partly cloudy" }]
    },
    { "type": "text", "text": "Now summarize the results." }
  ]
}
```

**Blocking: a tool use is unanswered.** Nothing here responds to `call_def456`. A server replying to `stopReason: "toolUse"` MUST answer every `ToolUseContent` item with a `ToolResultContent` item whose `toolUseId` matches it. Add a second `tool_result` block with `"toolUseId": "call_def456"`.

**Blocking: the message mixes content types.** The trailing `text` block asking for a summary has to go. This user message MUST hold tool results only. The `text` block nested inside the tool result's own `content` array is part of the result and can stay.

**Recommended: bound the loop.** The server keeps sampling for as long as the model asks for tools. Client and server SHOULD each put an iteration limit on tool loops, so add one on the server side even if the client has its own.

**Recommended: check what arrives.** The server passes the model's blocks to its tools without inspecting them. Validating message content is a SHOULD for both parties, which includes the server reading a sampling result.